`docker compose exec` runs the tunnel client's `doctor` command on a Docker Compose install of the Claude Enterprise MCP tunnel stack. Its output shows how the client connects to Anthropic, which is how you check that an HTTP forward proxy is in use. Run it from the deployment directory:

```bash
docker compose exec tunnel-client /tunnel-client doctor --config /etc/tunnel-client/config.yaml
```

The config path here is `/etc/tunnel-client/config.yaml`. Helm installs use a different one, `/etc/tunnel-client/config/tunnel-client-config.yaml`.